**Claude can't look things up behind the agency's web filter**

A network engineer gets tickets saying that Claude no longer finds current information online. The agency's secure web gateway permits that traffic only for specific URL paths.

Claude for Government release 2026.11.03.1 changed how Claude Desktop and Claude Code connect to web search. If a firewall or secure web gateway rule allows web search by URL path, the engineer must add the agency's Claude for Government address followed by this path to that rule:

```text
/gateway-api/mcp/web-search
```

Two relaunch cases also matter for these tickets. Claude Desktop asked members with web search on to relaunch once after that release. And after **Sign out everywhere**, a relaunch brings web search back. The engineer updates the rule and asks members in either case to relaunch Claude Desktop.